The `created_at` range parameters of the Compliance API's List remote sessions endpoint (`GET /v1/compliance/apps/sessions/remote`) bound results by the time each session was created. There are four, each taking an RFC 3339 timestamp: `created_at.gte` (at or after), `created_at.gt` (after), `created_at.lt` (before) and `created_at.lte` (at or before). This request asks for sessions created during one month:

```http
GET /v1/compliance/apps/sessions/remote?created_at.gte=2025-03-01T00:00:00Z&created_at.lt=2025-04-01T00:00:00Z
```